`terraform.tfstate`, `.terraform/`, and `.terraform.lock.hcl` must be kept, along with the rest of their folder, after you apply the Terraform setup file for customer-owned storage on Amazon S3 in Enterprise Frontier Safeguards (beta). The file, supplied by the Claude Console, has no backend block, so Terraform keeps its state in that folder. Without the state, the next apply fails at the bucket until you restore the state or run `terraform import` for the resources.